The Escalation heading in the practice profile of Anthropic's commercial-legal plugin (claude-for-legal repository) opens with a four-column table: "Can approve," "Without escalation," "Escalate to" and "Via." The template rows run from a junior person to the user, from the user to the GC (general counsel), and from the GC to a business owner. Below the table come dollar thresholds, if the user mentioned any, and the team's list of automatic escalations regardless of dollar value, such as unlimited liability or unfavorable IP.